**`read:claude_tag` and `write:claude_tag` mapped to HTTP methods**

`read:claude_tag` covers `GET`, and `write:claude_tag` covers `POST` and `DELETE`, across all endpoints of the Claude Tag API (beta, Claude Enterprise organizations only). An Enterprise Admin API key may carry either scope or both, and no other scope grants access. The write scope does not include the read scope, so a key limited to `write:claude_tag` can't call a `GET` endpoint. Such a key still receives the changed resource in the response to a change it makes.